**`expires_in` and the `sk-ant-oat01-` prefix**

`expires_in` is a field in the response of a successful Claude API Workload Identity Federation exchange, and its unit is seconds. It comes back from `https://api.anthropic.com/v1/oauth/token` together with `access_token`, whose value starts with `sk-ant-oat01-`. Seeing both after submitting a workload's identity token, such as one issued by AWS STS, shows that the exchange worked.